An aquarium's new deployment for Claude's feeding-schedule tools has passed its test, and the IT technician is ready to delete the old one. A spare Docker Compose machine, added months ago from the old deployment, is assumed to have picked up the new certificates by itself.

It hasn't. In a Claude Enterprise MCP tunnel, an added Docker Compose host keeps using the first install's certificate authority (CA) even after a second install with a new certificate option is running.

The technician moves it by hand, once the second install has passed the setup page's tool call test. Working with that host's own name and directory, the technician removes the host and adds it again from the second install, which is now the first host. Every added host gets the same treatment. Removal of the first install comes next, where an Owner revokes its CA if nothing else uses it.